**A new subsidiary and a step that isn't needed**

A bakery group with Claude Enterprise has an internal tool that lists what happened across its Claude organizations. Its developer keeps a runbook, and she is about to add a line: "switch on record access separately in each organization."

The feature she means is the **Compliance API**, which reads records for audits, and it isn't enabled organization by organization under a parent. A company with Claude Enterprise normally has a parent organization, which holds linked Claude Console and Claude Enterprise organizations. The Compliance API is one of the features turned on once for that parent, and it applies to every linked organization.

Her runbook needs a single entry: turn on the Compliance API for the parent. That covers the linked Claude Enterprise organization where staff use claude.ai and the linked Claude Console organization where developers build with the Claude API.